**Read, Grep, Glob, and LS only**

Four tools, Read, Grep, Glob, and LS, are all that skills and commands may name in `allowed-tools` once a plugin for the Claude plugin directory pins its npm packages with `package-lock.json`. This is one of the lockfile rules for organizations with Verified status. If a skill or command lists a different tool, the developer portal's validation stops the submission with **Pre-approved tools are limited beside a dependency install**.